A second CSV might be uploaded after a Claude Managed Agents session is already open, and it can still be given to that session and later taken away. Attaching needs the session ID, `type: 'file'` and the file's ID. Detaching uses a different identifier, the `sesrsc_` ID that the attach call returned, along with the session's ID as a named argument. In the Claude PHP SDK these steps are `add()` and `delete()` on the beta client `$client->beta->sessions->resources`.

```php
$resource = $client->beta->sessions->resources->add($session->id, type: 'file', fileID: $file->id);
echo "{$resource->id}\n"; // "sesrsc_01ABC..."

// Later
$client->beta->sessions->resources->delete($resource->id, sessionID: $session->id);
```